# Design note: acceptance rules for a Claude API cost audit

**Purpose.** This note sets the rules for accepting a cost change to an agent on the Claude API. It follows the insurance-claims example in the Claude Cookbook guide "Cost Optimization on the Claude API" (August 9, 2026).

**Two measurements.** Every configuration is scored on pass rate (the share of eval tasks answered correctly) and on cost per task.

**Reference point.** The unoptimized agent is measured first. In the Cookbook example, that agent used an Opus model at `effort=high` with its full tool loop, and it had neither caching nor context management. It answered 10 of 10 claims correctly, took 36 turns and spent $2.9063, about $0.29 per task. Later configurations had to come in under that cost.

**Quality rule.** The bar is set from the baseline and does not move. The claims example required near-100% accuracy, with all 10 cases correct, on the reasoning that mislabeled claims are more expensive than the inference they would save. Small savings still matter at volume: one cent per task across a million annual claims comes to roughly $10K a year.

**Evidence rule.** No change is accepted or rejected on one run. Outputs are nondeterministic, so both pass rate and cost per task can shift between runs of an unchanged configuration. Decisions rest on a representative distribution gathered from many parallel trials.

**First target.** The baseline agent paid full input price for about 13K tokens of system prompt and tool schemas on every turn of every claim, although that content never changed. Prompt caching addresses this waste by holding the processed prefix server-side for a limited time and reusing it across calls. It works only while the prefix block stays the same.